**I assumed any instrument export would fill in every ASM field once converted. Isn't that how it works?**

No. Not all laboratory instrument exports contain every field of the Allotrope Simple Model (ASM). For that reason the ASM schema overview in the instrument-data-to-allotrope skill of Anthropic's bio-research plugin says to report completeness, and it gives this example:

```python
def report_completeness(asm, expected_fields):
    found = set(extract_all_fields(asm))
    missing = expected_fields - found
    return len(found) / len(expected_fields) * 100
```

The function `report_completeness(asm, expected_fields)` collects the fields present in the ASM output into the set `found`, using the helper `extract_all_fields`. It subtracts that set from `expected_fields` to get `missing`. The returned value is a percentage: the number of found fields divided by the number of expected fields, times 100. The `missing` set is computed but not returned.